The operations head of an online shop is uneasy about assistants. Could one charge a customer's card, or alter a listing without anyone agreeing to it?

The `CLAUDE.md` of anthropics/commerce-agents sets four safety design rules for its shopping and merchant agents:

- Third-party content is fenced data.
- Writes are provenance-gated and capped in code.
- `checkout` charges nothing.
- Merchant writes apply only through host approval.

The repository's README describes the last two in practice. Nothing in the repository places an order, charges a card or changes a live listing. The `checkout` tool renders the cart for the host to complete, and every merchant write is staged until a person approves it.

The README also states a limit: business rules, authorization and compliance are the deployment's. The repository's `docs/` folder includes `safety.md`.